# Design note: hosts for a Cloud Storage cleanup connection in Claude Tag

**Goal.** Claude deletes several Cloud Storage objects at once when asked in a Slack channel, using a Google Cloud identity in Claude Tag's federated agent access. The identity keeps **Block requests that mint new credentials** on, so Agent Proxy's refusals apply (current behavior, may change).

**Constraint on the request.** The block refuses a `POST` when its entire path is `/`, `/upload`, `/download`, or `/resumable`, unless the host is `BUCKET_NAME.storage.googleapis.com`. Two forms handle a multi-object delete:

```
# Regional endpoint, bucket in the path
POST https://storage.us-central1.rep.googleapis.com/BUCKET_NAME?delete

# Bucket named upload, download, or resumable: the bucket's own host
POST https://upload.storage.googleapis.com/?delete
```

Either way, the connection's **Allowed hosts** have to cover the host in the URL.

**Constraint on host names.** **Allowed Google hosts** accepts `googleapis.com`, its subdomains, and subdomains of `clients6.google.com`. Both hosts above are subdomains of `googleapis.com`, so both qualify.

**Constraint on the bundle.** A bundle groups the connections that get attached to a channel. Within one bundle, a host can be covered by only one Google Cloud connection, and using a different provider or service account doesn't lift that rule. Choosing `*.googleapis.com` here would cover every subdomain, though not `googleapis.com` itself, and would keep any other Google Cloud connection in the bundle from covering one of those subdomains.

**Decision.** List only `storage.us-central1.rep.googleapis.com`, since no bucket involved has one of the three special names. The same workload identity provider can be connected again later, either with different hosts or in another bundle.